**Mentoring conversation: "Should I start by writing the driver?"**

*A new engineer is building a browser agent with the beta browser toolset in Anthropic's TypeScript SDK.*

**Junior:** I set aside the week to write a Playwright driver.

**Senior:** Try a provider's driver first. The driver is the piece that operates the browser, and with a ready-made one the whole agent looks like this. `ExampleBrowser` is a made-up name, so swap in a real provider's package and class.

```typescript
import Anthropic from "@anthropic-ai/sdk";
import { ExampleBrowser } from "example-browser-provider"; // made-up provider

const client = new Anthropic();
const browser = new ExampleBrowser();
try {
  const runner = client.beta.messages.toolRunner({
    model: "claude-opus-5-6",
    max_tokens: 1024,
    tools: [browser],
    messages: [{ role: "user", content: "Open example.com and tell me its heading." }]
  });
  for await (const message of runner) {
    console.log(message);
  }
} finally {
  await browser.close();
}
```

**Junior:** Where do I assemble the `tool_result`?

**Senior:** You don't. The SDK runs the checks you configure, passes each call that clears them to the driver, and builds the `tool_result` from what comes back.

**Junior:** Why the `finally` block?

**Senior:** The tool runner never closes the toolset. You can reuse `browser` across runs for that reason, and closing it at the end falls to you.

**Junior:** And if no provider's driver fits?

**Senior:** Then a custom one, built on a browser automation library such as Playwright, is the answer. It's the advanced case. Look at `browser-toolset` in the claude-quickstarts repository, which has an example driver in TypeScript and Python that controls Chromium through the Chrome DevTools Protocol (CDP). Keep in mind that the example isn't production code.